**We're rolling Claude out company-wide. How do we decide what it does alone and what people still handle?**

Treat it as a boundary you draw for each workflow and then adjust. For every workflow, decide which steps admins own, which steps champions own (champions are the enthusiastic adopters who build and test workflows for their departments), and which steps Claude runs by itself. That split is not fixed at launch. You move it based on evidence: when a workflow's output proves reliable, give Claude a larger share of the steps. When errors show up in a step, a person takes that step back. An organization-wide Claude rollout depends on this one discipline of assigning ownership step by step and revisiting it as results come in.